The Synthflow connector, which brings a Synthflow voice agent workspace into an AI assistant, lists tools for handling agent actions. In Synthflow, actions cover SMS, call transfers, bookings, custom API calls and data extraction. The tools on its Claude marketplace listing include these four:

```
create_action
delete_action
attach_action_to_agent
detach_action_from_agent
```

Two of them create or delete an action, and two attach an action to an agent or detach it.